**How to keep administrative monitoring of a Claude organization current**

Two changes from November 2026 affect what administrators can observe: a narrower scope for account activities in the Compliance API Activity Feed, and new encryption key events in organization webhooks, which are in beta.

**Check the Activity Feed's coverage**

1. List the email domains that your members use, and compare them with the domains that your parent organization has verified.
2. Identify members on unverified domains. As of the November 13, 2026 change, the feed does not record activities that belong to these members' accounts. Examples are signing out, deleting an account, and signing in through an email link or a social login.
3. Leave your handling of SSO sign-ins as it is, because the feed records them as before. History is also intact: activities recorded ahead of the change stay in the feed.
4. To record account activities for the uncovered members, verify their domains. Find out how verification affects your SSO before you proceed, since verifying a domain can have an effect on it.

For example, if employees use a verified company domain and a contractor uses a different, unverified one, an employee's sign-out is recorded and the contractor's is not.

**Handle encryption key events**

These steps apply if you use a customer-managed encryption key held in your key management service.

1. Handle `external_key.failed` in your organization webhook receiver. Anthropic sends it when your key management service keeps refusing the key. Route it to the team that operates that service.
2. Handle `external_key.recovered`, which Anthropic sends when the key works again. It is a natural signal for closing the alert that the failure event opened.

Both event types were added on November 16, 2026.